**Q: I own our company's Claude Enterprise organization and have the clinical trial protocol ZIP ready. Is there anything to switch on before I upload it?**

Yes, check two switches first. As an organization owner on a Claude Team or Enterprise plan, open Organization settings, search for "Skills", and click the first result. There, make sure the switch for skills and the switch for code execution are both turned on. One alone is not what you want; confirm both. With those on, you can go on to upload the `clinical-trial-protocol-skill` ZIP file, which holds the Clinical Trial Protocol Draft Generation sample skill. Review and edit that skill for your organization's workflows before the upload.